# Code review: admin helpers on the Anthropic Python SDK's beta organization API

A teammate submitted these helpers, which call beta resources in the Anthropic Python SDK. The `client` argument is an SDK client.

```python
def approve_request(client, directory_connector_id):
    return client.beta.organization.connector_requests.approve(directory_connector_id)

def deny_request(client, directory_connector_id, **params):
    return client.beta.organization.connector_requests.deny(directory_connector_id, **params)

def block_requests(client, directory_connector_id):
    return client.beta.organization.connector_request_blocks.set(directory_connector_id)

def attach_workspace(client, destination_id, workspace_id):
    return client.beta.organization.telemetry_destinations.workspaces.add(
        workspace_id, destination_id=destination_id
    )

def new_webhook(client, **params):
    return client.beta.organization.webhooks.create(**params)
```

**`approve_request` and `deny_request`:** The asymmetry is correct. `approve` (POST /v1/organizations/connector_requests/{directory_connector_id}/approve) accepts only the ID, whereas `deny` (POST /v1/organizations/connector_requests/{directory_connector_id}/deny) also accepts params. Both can be annotated as returning `BetaConnectorRequest`.

**`block_requests`:** `set` is the right name, because connector request blocks use it in place of a `create` method. It sends POST /v1/organizations/connector_request_blocks/{directory_connector_id} and returns `BetaConnectorRequestBlock`. Please add the reverse helper around `delete(directory_connector_id)`, a DELETE on the same path that returns `BetaDeletedConnectorRequestBlock`.

**`attach_workspace`:** The URL, /v1/organizations/telemetry_destinations/{destination_id}/workspaces/{workspace_id}, names the destination first, but the method is `add(workspace_id, *, destination_id)`. Passing `destination_id` by keyword, as done here, is required. This POST returns `BetaTelemetryDestinationWorkspace`. A detach helper should call `remove(workspace_id, *, destination_id)` the same way; that DELETE on the same path returns `BetaDeletedTelemetryDestinationWorkspace`.

**`new_webhook`:** Annotate this as `BetaNewOrganizationWebhookEndpoint`, the type that POST /v1/organizations/webhooks returns through `create`. Future helpers for `retrieve(webhook_endpoint_id)` and `update(webhook_endpoint_id, **params)`, a GET and a POST on /v1/organizations/webhooks/{webhook_endpoint_id}, will return `BetaOrganizationWebhookEndpoint`.